**Q: Porting our bash spawn script to a Go poller. Will the container need a different variable name for the session credential?**

No. A self-hosted Claude Managed Agents (beta) worker in a per-session sandbox receives the work item's secret, the credential Anthropic issues for that session, through `ANTHROPIC_WORK_SECRET`. The name holds whether `ant beta:worker poll --on-work` claimed the work or the Python, TypeScript, or Go SDK poller did. Only the place you read the value from changes: in Go it is the `Secret` field of each claimed work item.

Treat the variable as visible to the agent, whose commands can read the worker's environment. Set it only in the sandbox for that one session, and keep it out of your logs.